**Four Distinctions Kept by the root-cause-capa Skill**

Several rules in the root-cause-capa skill, from Anthropic's Claude for Manufacturing plugin, separate things that look alike in a quality report. NCR means nonconformance report, SPC means statistical process control, and the 8D is the corrective action report with parts D1 to D8.

| One case | The other case |
|---|---|
| **Data join:** a record ties the work order to the lot, part or event, for example a lot number on its row or a receipt against it. | **Text mention:** only the NCR's free text names the work order. It is labelled "per NCR text, not a data join", and conclusions resting on it say so. |
| **Measured, in control:** five SPC rows are printed (centreline, upper limit UCL, lower limit LCL, the basis, and the run rule with its result). The basis gives the chart, the number of points and the runs. | **No measured characteristic:** the rows are omitted, and the run reports this under checks that could not run. |
| **Corrective action:** it sits in D5 and names, on its own line, the D4 causal link it breaks. | **Action breaking no link:** a quarantine or re-inspection goes to D3 if containment, or is labelled "improvement, not corrective action" outside D5. |
| **Populated from evidence:** D1 to D5 and D7 in any unblocked 8D, even with thin evidence or a tie, with D4 keeping its ranking and uncertainty. | **Placeholder:** D6 and D8 stay empty and structured, even after a request to "fill it in completely". |

The skill supplies reasons. An unsupported join widens the suspect scope on an assertion, and that scope is the number told to a customer. "Computed, no drift found" counts as a result. D6 and D8 need a real-world outcome and a human signature, so pre-filling D6 would falsely record verification.